A campaign lead finds strict corporate style rules confining and asks how a company might give its promotional team more room without dropping the rules, and what happens when even that is not enough. Both points are covered in `REFERENCE.md`, the sample guide for the made-up Acme Corporation in the applying-brand-guidelines skill of Anthropic's claude-cookbooks repository. Marketing gets its own allowances: it can use the full secondary color palette, it may include approved imagery, and it follows social-media-specific guidelines when applicable. Anything beyond the rules is treated as an exception, and the instruction reads "Submit request to brand team with business justification". In the sample, the brand team is reached at brand@acmecorp.example or in the #brand-guidelines Slack channel. A campaign needing an off-palette color would therefore start with a justified request.